Verifying incoming webhook payloads in a self-hosted Claude Managed Agents (beta) setup takes a signing key, which you supply on the webhook handler host as `ANTHROPIC_WEBHOOK_SIGNING_KEY`. Pointing a worker at an API endpoint other than the default is a separate, optional step. For that, set `ANTHROPIC_BASE_URL` on the host where the worker runs:

```bash
export ANTHROPIC_BASE_URL="<your API endpoint>"
ant beta:worker poll
```